**One relative path blocks every new plugin folder**

Adding plugin folders to a running TypeScript Agent SDK session is all or nothing where entry format is concerned. If any entry is malformed or carries a relative `path`, Claude Code turns down the whole list, including the valid entries. Every item must have the shape `{ type: "local", path }` with an absolute `path`. Otherwise the `reloadPlugins()` call carrying `addPlugins` (Agent SDK v0.3.301 or later, Claude Code v2.1.301 or later) rejects with `add_plugins must be a list of { type: "local", path } entries with absolute paths`.